Who can carry out a Workload Identity Federation setup from Azure to the Claude API depends on three kinds of work. Giving a workload its identity means assigning managed identities, or configuring Entra Workload Identity on Azure Kubernetes Service (AKS), and that permission lives in the Azure subscription. Creating the single app registration and service principal for the token audience takes permission in the Microsoft Entra tenant. Adding service accounts, federation issuers and federation rules for the Anthropic organization takes permission in the Claude Console.